**Questions and answers about Horizon3 NodeZero in the Claude marketplace**

**Where is Horizon3 NodeZero listed, and how is it added?**
It appears as a plugin at claude.com/marketplace/plugins/horizon3-nodezero, where an "Add to Claude" button installs it. The page summarizes the plugin in one line: "Run NodeZero pentests, analyze exploits & verify fixes." The word pentest is short for penetration test, a security test that tries to exploit weaknesses in a system.

**How does the plugin help decide which findings come first?**
Its marketplace listing says that users can access exploitability data and proof-of-exploit context, and that this information lets them prioritize what actually matters.

**How is a fix checked?**
The listing describes validating fixes by running verification tests, a step that follows prioritization.

**What does the listing say about AI workflows?**
It says that assessments can be launched rapidly and their results ingested to fuel agentic verification workflows. The stated aim is for NodeZero to become a native part of a user's AI workflows, so that tests are launched, findings analyzed and remediation confirmed without the user switching tools.

**How many tools come with the plugin, and what are they called?**
There are seven. In alphabetical order:

```
fetch_h3_graphql_docs
get_h3_terminology
get_pentest_details
get_vulnerability_details
run_h3_graphql_query
run_h3_graphql_request
setup_pentest_scope
```

Two of the names, `run_h3_graphql_query` and `run_h3_graphql_request`, differ only in their last word, and they are listed as separate tools.